**Where automatic fallback for Claude Fable 5 worked in June 2026**

Claude Fable 5 to Opus 4.8 was the only route along which the API could automatically retry a classifier-blocked request, according to the Claude Cookbook on June 9, 2026. The retry was offered to customers on the Claude API and on Claude Platform on AWS. Anthropic expected at the time to broaden the support. The feature with these limits is server-side fallback, which is requested with the `server-side-fallback-2026-06-01` beta header.